The `strict: true` setting on a Claude API tool turns on strict tool use, which constrains Claude's tool input to the tool's schema. This setting is the first thing to cut back when a structured outputs request hits the complexity limits or returns `Schema is too complex for compilation.` Leave it on for critical tools, meaning those where a schema violation causes real problems. Simpler tools can go without it and depend on Claude's natural adherence to the schema. Flattening nested structures and splitting requests come later in the order of fixes.